After its setup script ran, a tool-lending library's PHP app saved two values about its Claude agent: an identifier and a version. The developer now wants each new run to name both, using a plain array like the rest of the codebase.

The session call of Claude Managed Agents accepts that. In `$client->beta->sessions->create()`, the `agent:` argument can be an associative array with three keys:

```php
$session = $client->beta->sessions->create(
    agent: ['type' => 'agent', 'id' => $agent->id, 'version' => $agent->version],
    environmentID: $environment->id,
);
```

`type` is the literal string `'agent'`, while `id` and `version` are the values that `$client->beta->agents->create()` returned. The agent must already exist before a session can start. Two other accepted forms are the bare `$agent->id` and the typed `BetaManagedAgentsAgentParams::with(id: $agent->id, version: $agent->version)` (PHP SDK 1.0.0 or later).